An IAM policy is half written on the screen of a developer at a solar-panel quoting service. The company uses Claude Platform on AWS, and a scheduled job should pick up the cases Anthropic sends so the team can answer within 7 calendar days.

The job will call the Safety Cases API, a beta part of the Compliance API. With the Compliance API turned on, the calling IAM principal must be allowed two groups of actions:

- the IAM actions for Safety Cases
- the two AWS STS actions that every caller needs

The Safety Case actions cover every workspace, so limit who gets them. The job authenticates with AWS credentials and doesn't need the `anthropic-workspace-id` header. Any region's base URL works, and each request carries the `anthropic-version` header.

To verify the policy, list Safety Cases. A 200 response confirms access even when the list is empty.